**Ctrl+R doesn't open the transcript anymore?**

*I learned that Ctrl+R toggles the transcript in Claude Code. After updating, it does something else entirely. Did I break my setup?*

Nothing is broken; the key was reassigned. Claude Code 1.0.113 (September 13, 2025) moved the keybinding for toggling the transcript from Ctrl+R to Ctrl+O. Six days later, Claude Code 1.0.117 (September 19, 2025) gave the freed key a new job by adding Ctrl-R history search, which recalled previous commands the way bash and zsh do. After those two releases, Ctrl+O toggled the transcript and Ctrl-R searched your history. Tips that pair Ctrl+R with the transcript describe versions before 1.0.113.